**Q: Should we turn on automatic updates for the infrastructure behind our AI agents, or keep a manual approval step?**

A: Anthropic's guide "Zero Trust for AI agents" recommends enabling automatic updates at the infrastructure layer, with one condition: do it on any component where the risk of an automated update causing an outage is acceptable. The reasoning is about time. Manual approval steps add delay, and the guide says delay is now the primary risk. For each component, then, the question is whether you can accept the chance that an automated update takes it down. Where you can, the guide favors letting updates apply automatically instead of waiting for a person to approve them.